**How to update error handling for the December 2026 releases of the Anthropic Python SDK**

These steps bring an application's error handling and tracing in line with versions 2.21.0 through 2.24.0.

**Step 1: Add the new error codes to your handler.** The table lists each code with the release that added it.

| Error code | Version | Date |
|---|---|---|
| `mcp_server_name_invalid` | 2.21.0 | 2026-12-14 |
| `organization_mcp_servers_disabled` | 2.23.0 | 2026-12-18 |
| `organization_media_urls_disabled` | 2.23.0 | 2026-12-18 |
| `schema_compilation_rate_limit_exceeded` | 2.23.0 | 2026-12-18 |
| `cmek_not_approved` (message creation) | 2.24.0 | 2026-12-21 |

**Step 2: Rename the plugin-related error types.** When 2.21.0 added plugins outside beta, the errors and details types for `unsupported_charset`, `skill_name_taken`, `scan_pending`, `scan_failed`, `registration_pending` and `plugin_name_taken` dropped their Beta prefix and left the beta namespace. Beta callers that catch or annotate these types must switch to the new names.

**Step 3: Remove a dead branch.** The same release took the `organization_member` variant away from the target of a plugin's installation setting, so code that handles that variant has nothing left to match.

**Step 4: Review your traces.** Version 2.21.0 added the refusal category to the OpenTelemetry spans that the client produces. An application that exports those spans can read the category of a refusal there.

**Step 5: Simplify custom tool definitions if it helps.** Also in 2.21.0, the SDK's types began accepting a plain map for a custom tool's input schema, so a schema that the application already holds as a plain map can be passed as it is.